**Q: Does the Claude judge in the Cookbook RAG eval give partial credit for a mostly right answer?**

It doesn't. The verdict is either `true` or `false`, and one missing critical item was enough to fail an answer. The recorded run of the Claude Cookbook guide on retrieval augmented generation (RAG), published July 2, 2024, used Claude 3.5 Sonnet as the judge and shows a clear case. A question asked about regional availability, and the reference answer listed three regions: the United States, Canada and Europe. The pipeline's answer named Canada and Europe but left out the United States. The judge acknowledged that the two named regions were correct, called the missing one a significant omission, and graded the whole answer `false`.